A self-hosted Claude Managed Agents server offers risk detection, the review of agent sessions for risky acts, without any configuration whenever it's able to run it. An operator who doesn't want the server to offer the feature sets one value to `false` and applies the change. The matching environment variable is `CMA_RISK_DETECTION__SERVE`, but Docker Compose and Kubernetes deployments must use the settings file, where the key is `risk_detection.serve`.